Suppose a teammate should be able to read and list workspace resources on Claude Models on Google Cloud (Anthropic managed), with no ability to send messages or count tokens. That need matches the full set of `get` and `list` permissions on workspace resources and nothing further. The predefined Google Cloud IAM role made of exactly that set is Claude Viewer, `roles/claude.viewer`.